Rendering a finished audio master is slow, so a music production assistant on the Claude Messages API holds back its reply until the render tool completes. Meanwhile Claude could have been drafting the liner notes that the musician also requested.

Async tools, launched on the Messages API on December 9, 2026, let Claude keep working during a slow tool call. The pattern has three parts:

1. The application answers the render call right away with a `tool_result` block that has `"status": "running"`.
2. Claude continues with other work, and the application sends the tool's result when it's ready.
3. If the application declares the new wait tool in `tools`, Claude calls it when it has nothing else to do or say until a result arrives.

Support depended on the platform and model. On the Claude API, the Models API value `capabilities.async_tools.supported` tells the developer whether a model qualifies.